**What's the feature called that stops the server from holding back tool input while Claude is generating it?**

That is fine-grained tool streaming. On Claude Platform, it streams a tool's input JSON without server-side buffering, and the benefit is lower latency.

For context, tool input in a Messages API stream arrives as `content_block_delta` events of type `input_json_delta`, each with a `partial_json` fragment:

```sse
event: content_block_delta
data: {"type":"content_block_delta","index":1,"delta":{"type":"input_json_delta","partial_json":"{\"query"}}
```

Consider the feature when the wait for tool arguments matters to your application. Remember the general recovery rule for streams too: a tool use block that gets interrupted cannot be partially recovered, and streaming resumes only from the most recent text block.